Sharing in a session built on the Zoom Video SDK for Web can change in three ways that the client reports as events. If the share settings are altered, the client emits `share-privilege-change`. If the user is forced to stop sharing, it emits `passively-stop-share`. If anyone begins or ends a share, it emits `active-share-change`. The event-handling guide of the partner-built Zoom plugin, in Anthropic's knowledge-work-plugins repository, files all three under Share.

```javascript
client.on('passively-stop-share', (payload) => {
  console.log('Forced to stop sharing:', payload);
});
```